Lawyers who redline, compare, and review documents in Word can have Claude do that work in the open document. Anthropic says Claude performs full redlining using tracked changes, compares documents, and carries out review at the scale of an MSA (master services agreement), with no need to leave the doc. The offering that provides this is Claude for Microsoft 365, as described on the Claude for legal teams page.